**I turned on Bash sandboxing in Claude Code. Does that mean every single shell command is now contained?**

No. Bash sandboxing limits where Claude's shell commands can write and which websites and servers they can connect to, but some commands can run outside the sandbox, where none of those limits apply. The clearest case is any command matching a pattern in the `sandbox.excludedCommands` setting. By default, Claude can also ask to retry a command unsandboxed, such as after it fails, and commands you type after `!` can run outside the sandbox too. If the sandbox fails its startup check, the default is that Claude's commands run unsandboxed. Bash sandboxing in Claude Code also isn't a security boundary.